# Checklist: moving a local session into a project from the desktop app

In the Claude desktop app, a local Claude Code session can become a thread in a project, the public-beta feature in which Claude coordinates parallel work from one conversation. The app copies part of the session and archives the original, so the order of steps matters.

**Before the move**

- If the session has a worktree, make sure its uncommitted changes will be kept when the session is archived.
- If the thread needs your code, push the branch and add the repository to the project now. The folder's code and text files don't travel with the session.
- Be aware that the app sends Anthropic the repository's address and any remote host name, both when you open the session's menu and when you perform the move.

**The move**

Open the session's menu and choose **Move to project** if it's offered, either in the menu itself or in the **Move** submenu.

| Moves | Doesn't move |
|---|---|
| Your messages, including pasted content | Tool output |
| Claude's replies | The folder's code and text files |
| Details such as title, folder path, remote host, and tool names | |

Files that you attached can move too, except code and text files located in the session's folder.

**After the move**

- Tell Claude the name of the branch you pushed.
- Expect the original to be archived, although the app can leave it open when part of it couldn't be moved.
- Don't count on project cleanup to remove the local original. It survives deletion of the thread and deletion of the project.